Anthropic has no control over which tools a plugin developer makes available. It also cannot verify that the tools will work as intended, or that they will stay unchanged. For these reasons, users are told to use plugins only from developers they trust, a caution that is printed on the Claude marketplace page for the Abacum plugin.